`option.WithProfile`, passed as the only credential option to `anthropic.NewClient`, is used as it is in the Anthropic Go SDK v2 (Claude API version `2026-10-21`). That holds for any single credential option: no other credential is read from the environment or from a profile on disk. In v1, `ANTHROPIC_API_KEY` and `ANTHROPIC_AUTH_TOKEN` won over `option.WithProfile`, `option.WithConfig` and `option.WithFederationTokenProvider`.

```go
client := anthropic.NewClient(option.WithProfile("work"))
```